A developer advocate has drafted clearer rules on respectful behaviour for the Model Context Protocol (MCP) Code of Conduct, along with a purely informational page for community newcomers. He wants to know whose sign-off each one needs.

The MCP Governance Working Group's charter puts both on a two-step route: working group consensus, followed by Core Maintainer approval. That route covers three kinds of change:

- Code of Conduct content revisions
- a new doc under `docs/community/` that sets no policy
- amendments to the group's own charter

The no-policy condition matters for his informational page. If it introduced a new governance policy, it would instead need consensus to sponsor, a Process SEP and a Core Maintainer vote.

Should his ideas call for the group to take on work beyond its current remit, that is a scope expansion, which also requires Core Maintainer approval.